**Q: I've taught fourth grade for years, and I assumed that in tiered math worksheets the glossary and sentence frames go only to the struggling group. Is that how Anthropic's `k12-lesson-differentiation` skill handles it?**

No. The math reference of the `k12-lesson-differentiation` skill (GitHub repository anthropics/k12-teacher-skills) requires all three worksheets, for the below, at and above tiers, to include four elements: a vocabulary glossary, sentence frames, the "If you finish early" anchor task and an open-ended reflective prompt. The requirement is tied to rubric O5, which calls for UDL across all tiers. The skill's default UDL features are sentence stems and a vocabulary glossary in every worksheet, not only the Below one.

These four elements are pulled from the `shared` data, the content that all tiers draw on. That makes them identical across tiers by construction.